Suppose an IT team already manages access to every business application in the company and is now rolling out the Model Context Protocol (MCP). The team may need to restrict certain MCP servers to authorized employees, or may want one admin console from which access can be granted and taken away. Each of these needs points to the same choice, which is MCP's Enterprise-Managed Authorization extension.